**Q: Too many sessions in the Claude Code agents view. Can I narrow the list by name?**

Use the `n:<text>` filter, which Claude Code 2.1.287 added to the agents view on October 1, 2026. It matches session names and tasks, so for sessions about billing you would enter:

```
n:billing
```

In that version, a filter also began showing matches that sit inside collapsed sections, and pressing Enter opened the first match. The Enter behavior was revised the next day: version 2.1.288 (October 2, 2026) changed it to open the session whose name matches best instead of the top row, and added Ctrl+F for finding a session by name.